# Troubleshooting: surprises with third-party connectors in Claude

A connector exposes tools to Claude from a server, and its label (Verified, Community or Custom) reflects how much Anthropic has reviewed it.

**Symptom: Claude shows "Unverified" on a connector.**
Check whether you added the connector yourself. A connector that you added is a Custom connector, and Anthropic hasn't reviewed it. Claude can mark such a connector **Unverified** while its MCP App is open.

**Symptom: a connector's tools differ from the ones you saw last week.**
The developer of a third-party connector decides which tools it exposes and can change them at any time. This is true under every label, including Verified. If the change was unexpected, reconsider whether you still trust the developer.

**Symptom: a Community connector has more reach than you expected.**
The Community label says that a third-party developer built the connector and that Anthropic screened it without an in-depth review. The label isn't a restriction on the tools. Once the connector is connected, its tools get the same capabilities and access as any connector you grant.

**Symptom: you can't tell who is responsible for the data a connector receives.**
Anthropic doesn't run a third-party connector's servers and doesn't control how the connector handles your data. A place in the Connectors Directory doesn't alter that, and neither does a checkmark. The developer is the party that operates the connector.